**Why files must stay available during a threaded conversation**

Cleanup code that removes a file right after the turn that introduced it is a poor fit for a Claude Messages API conversation sent with the `thread` field. All files used anywhere in that conversation need to remain available, even though later requests carry only new messages. The reason is that the server's stored conversation keeps references to files. This is how message threads, a beta using the `message-threads-2026-08-12` header, handle them.